A developer choosing a Fable model on Claude Platform should look first at Claude Fable 5.2, because it is the current one. The Fable model that came out on September 1, 2026 remains available, but it is now classed as legacy, and Anthropic suggests that its users consider moving to Claude Fable 5.2. That older model is Claude Fable 5.1, and an application whose Claude API requests name `claude-fable-5-1` is running on it.